To bring Wiley's peer-reviewed journal content to a team in Claude, an organization owner on a Team or Enterprise plan starts in Admin settings and opens Connectors. Clicking "Browse connectors" leads to the entry needed here, "Scholar Gateway". After clicking that entry, the owner finishes with "Add to your team". The Scholar Gateway connector is in Beta, and its use depends on a Wiley subscription.